Customers of a no-code automation builder pick their Claude model from a dropdown. The activity feed, which lists Claude's notes between tool calls, fills up for some choices and stays sparse for others, because the renderer reads only `text` blocks.

Where the notes land depends on the model. These models write them as progress updates (beta) in `thinking` blocks:

- `claude-fable-5-2`, `claude-fable-5-1`, `claude-fable-5`
- `claude-mythos-5-2`, `claude-mythos-5-1`
- `claude-opus-5-6`, `claude-opus-5-5`
- `claude-sonnet-5-6`, `claude-sonnet-5-5`

Any other model puts such notes in `text` blocks. Claude Opus 5.6, Claude Sonnet 5.6 and Claude Sonnet 5.5 use both: a note longer than a sentence or two is a progress update, while a briefer remark remains `text`.

The feed should read both block types. For the listed models, the request also needs thinking `display: "updates"` with the beta `thinking-display-updates-2026-08-18`, since the default `"omitted"` leaves update blocks empty.